**Pointing Claude Tag at an earlier post as the format**

A previous post can serve as the format reference for a recurring Claude Tag task, such as a monitor or digest that Claude posts to a Slack channel on a schedule. Once one of the posts matches the format you want, refer to it directly, for example: "use the format from your 9am post going forward." This is an additional option next to spelling out item length, the status legend and what to leave out.